**Agent count and thread count are different measures**

The 1,000 limit on a Claude Managed Agents workflow run (beta) counts agents that the workflow starts over the run's life, not session threads. A session thread is where one of those agents works, and the server is able to run a failed agent again on a fresh thread. Those reruns can push a run's threads above 1,000 while its agents stay within the limit. The session's child-thread limit doesn't restrain them either, as a run's threads are exempt from it.